# Lab exercise: sort six Claude API responses from a catalog pipeline

A retailer's pipeline sends product descriptions to the Claude Messages API and uses structured outputs, supplying a different JSON output schema for each product category. It also creates resources through the API. Below are six failed responses with the reasoning for each.

1. **429, error code `schema_compilation_rate_limit_exceeded`.** The organization has spent its share of the time for compiling schemas. Waiting helps, and so does merging categories so that fewer different schemas are sent.
2. **529 `overloaded_error`.** Unlike a 429, which reflects the organization's own usage, this status reports temporary overload of the API, possibly from high traffic across all users. It can also mean that the schema cannot be compiled right now, in which case the pipeline retries later.
3. **500 with type `timeout_error`.** The type is more informative than the status here. The request reached the server's time limit before any response started, so it is treated like a 504 and not like an `api_error`. Long Messages API requests should switch to the streaming Messages API.
4. **413 `request_too_large`.** One request held more bytes than its endpoint permits and has to be made smaller.
5. **409 `conflict_error`.** The call clashed with a resource's current state. Typical causes are a concurrent modification and a unique value already in use. The pipeline fixes the clash first and retries afterward.
6. **404 `not_found_error`.** The API could not find what was requested. The endpoint path and each resource ID in the URL need checking.